Before changing anything, an owner should check whether the Claude desktop app's browser is already enabled, because it usually starts that way. Team plans have it on from the start, and so do Enterprise plans that haven't switched it off. The exception is an organization with HIPAA enabled, where it remains off until an owner enables it under **Organization settings > Capabilities**. These are the defaults for Claude's built-in browser.